Firecrawl's tools are not limited to slash commands such as `/firecrawl:scrape`. With the Firecrawl plugin for Claude Code, the tools can also be used directly in conversation. A user can ask Claude to scrape a URL, to search the web for information, or to gather competitive research across multiple sites.